**Q: Weird one. Our git plugin marketplace is pinned to a commit, yet Claude Desktop fetched it again after an update, and one plugin has vanished. What happened?**

That matches a change to `allowedPluginMarketplaces` in Claude Desktop v18.19841.1 (2026-12-01). For marketplaces in git repositories, the app began putting a copy of each symbolic link's target in the link's place. It also fetched each such marketplace again after the update, even at a pinned commit.

A plugin is left out if its folder or manifest is a submodule, or a link that the app cannot copy. Check whether the missing plugin fits either case. To fix it, replace the submodule or link with real files in the repository, then update the pin.